**Q: Our server values file sets both `database.url` and `migrate.database.url`. Which one do I use to restore a self-hosted Claude Managed Agents backup on Kubernetes?**

A: Use `migrate.database.url`. `database.url` is the fallback for when `migrate.database.url` isn't set. That connection string names the `<database>` and `<role>` that the restore commands refer to.

Adjust two things before you use it. Leave out any password, because the restore command prompts for it. If the string contains a certificate path, point it at a copy of the certificate on the machine where you run the restore. For the load itself, change the database name in the string to `<database>_restored`.